**`This shell -c script runs rm and could not be checked`**

`This shell -c script runs rm and could not be checked` is a message Claude Code can show for an inline script, meaning a script passed with `-c` to `sh`, `bash`, `zsh` or a similar POSIX shell. A command carrying this message counts as a critical-path removal, the category for `rm` and `rmdir` commands aimed at protected directories such as your home directory or the filesystem root. Read the script before you approve it.